Every so often a subtitling studio ships an episode with a gap in its translated captions, and the job log says "complete." The studio's agent runs on Claude Managed Agents, and its TypeScript check for declined work is one line:

```typescript
const refused = stopReason.type === "refusal";
```

That line can miss refusals. When Claude Managed Agents refuses a turn, the `session.status_idle` event reports it, but either `stop_reason.type` or `stop_details.type` can be the only field that shows it. Switching the check over to `stop_details.type` alone would leave the same blind spot in the other direction. The fix reads both:

```typescript
const refused =
  stopReason?.type === "refusal" || stopDetails?.type === "refusal";
```

Here `stopReason` and `stopDetails` hold the `stop_reason` and `stop_details` values. The optional chaining matters because `stop_details` is `null` on any turn that wasn't refused.